Adult learners want evening pottery and language classes, so a course-finder app must click through community college catalogs. The app already sends tools of its own to the Claude Messages API, and its developer wonders what else the request needs. The browser use tool takes two things: a `browser_toolset_20260801` entry in `tools`, with no `name`, and a user prompt that calls for working with webpages. Other tools can stay in the same array. In Python:

```python
client = anthropic.Anthropic()

response = client.messages.create(
    model="claude-opus-5-6",
    max_tokens=2048,
    tools=[{"type": "browser_toolset_20260801"}],
    messages=[
        {"role": "user", "content": "Open example.com/courses and list evening classes."}
    ],
)
```

Here `claude-opus-5-6` responds with `stop_reason: "tool_use"` and one or more `tool_use` blocks naming member tools, the individual browser operations such as `navigate`. The app runs those calls in its own browser and returns the results.